A compliance analyst reruns a comparison of new rules against the company's policies every few weeks. She worries that one shortfall, found three times, will appear as three separate problems and inflate the count that her boss sees.

The gap-surfacer skill in the regulatory-legal (Regulatory Counsel) plugin of Anthropic's claude-for-legal repository covers this in Mode 1, its ingest mode. When the plugin's policy-diff skill finds gaps between a regulation and a policy, gap-surfacer tells Claude to append them to the tracker file:

```
~/.claude/plugins/config/claude-for-legal/regulatory-legal/gap-tracker.yaml
```

Claude is also told to de-duplicate. The test has two parts: the same requirement plus the same policy equals the same gap, and it is not counted twice. If her three runs flag one requirement against one policy, the tracker should hold a single entry for it.